**Our incident chatter lives in Slack and the paging history is in PagerDuty. How does Claude Cowork get at both when writing a postmortem, and what will it pull?**

Add a connector for each tool you want Claude to use. Connectors let Claude work directly with your systems, and you control the permissions and access.

The two you named do different jobs. The Slack connector reads the incident channel end to end and pulls every timestamp, decision, and status update. The PagerDuty connector pulls the alert timeline, who was paged, and when the incident was acknowledged and resolved. With both connected, Claude has the conversation record and the alerting record to build the timeline from. A Datadog connector is also available as an optional extra for graphs.